A fitness-coaching app on Claude Fable 5.1 edits old messages, yet the developer cannot make the resulting failure appear reliably in a test suite.

The failure comes from the history-editing check, which rejects a `thinking` block as "bound to a different conversation" once the system prompt, tools or earlier messages change. Claude Fable 5.1 and Claude Opus 5.5 do not enforce it for every account: with `prefix_mismatch_behavior` unset, the 400 is only possible. On Bedrock and Vertex, that possible 400 applies to accounts and projects that first used Claude there on or after August 31, 2026; earlier ones might or might not get it.

Setting the value to `"error"` makes the 400 certain, which suits a test. The field needs the beta header `anthropic-beta: thinking-binding-controls-2026-08-01`.

```json
{"thinking": {"type": "adaptive", "block_binding": {"prefix_mismatch_behavior": "error"}}}
```